A backend developer at a logistics company spends her whole day in one code editor and has heard that her AI assistant could work much better there when connected to outside systems. She missed whatever live session explained it and wants something technical she can watch on her own schedule.

Claude.com hosts an on-demand webinar for this, titled "Building the future of AI coding with MCP in VS Code and Claude". It is described as a technical deep dive into how VS Code's full MCP implementation unlocks powerful AI coding workflows with Claude. Because it is on demand, she can watch it when she has time. The featured speakers are Theo Chu, Product Manager, MCP at Anthropic, along with Harald Kirschner and Burke Holland of Microsoft. The webinar is at https://claude.com/resources/webinars/future-of-ai-coding-mcp-vs-code.